Will calls to the internal rehearsal-scheduling server get sent out through the company's outbound gateway by mistake? An engineer at an orchestra's administrative office worries about this and starts compiling a list of internal hostnames to exclude.

The list isn't needed for a Claude Enterprise MCP tunnel stack. Connections to Anthropic are the only ones that use a forward proxy, the intermediary that a network places in front of outbound traffic. For that reason the stack needs no `NO_PROXY` variable.

One environment variable does the job, `HTTPS_PROXY`, given to the setup component and the tunnel client. Despite the variable's name, the address begins with `http://`:

```yaml
- {name: HTTPS_PROXY, value: "http://proxy.example.corp:3128"}
```

Don't set `HTTP_PROXY`. On a network without a forward proxy, skip this configuration altogether.